A 200 status does not show that an OpenTelemetry destination accepted a test span, because the Claude API returns 200 for a 2xx answer from the destination and also when no 2xx answer came. The caller has to read `result`: its type is `success`, or it is `failure` with `error` giving the reason. This applies to `POST /v1/organizations/telemetry_destinations/{destination_id}/test`, the beta Test a Telemetry Destination endpoint.